`gcloud kms keys update` changes an existing Google Cloud KMS key, and in Claude's customer-managed encryption key (CMEK) setup it supplies the label that verification requires:

```bash
gcloud kms keys update <your-key-name> \
  --project=<your-project-id> \
  --location=<region> \
  --keyring=<your-keyring-name> \
  --update-labels=anthropic-org-<ORGANIZATION_UUID>=true
```

Replace `<ORGANIZATION_UUID>` with your Anthropic organization ID in lowercase. The key name, project ID, region and key ring name can all be read from the key's full resource name. Any labels already on the key are kept.